**Q: Writing a changelog for our SDK wrapper. Which `claude-3` family models went away between January and April 2026, and on what dates?**

Four models were retired in that stretch:

| Model | ID | Retired |
|---|---|---|
| Claude Opus 3 | `claude-3-opus-20240229` | Jan 5, 2026 |
| Claude Sonnet 3.7 | `claude-3-7-sonnet-20250219` | Feb 19, 2026 |
| Claude Haiku 3.5 | `claude-3-5-haiku-20241022` | Feb 19, 2026 |
| Claude Haiku 3 | `claude-3-haiku-20240307` | Apr 20, 2026 |

Claude Haiku 3 outlasted Claude Haiku 3.5 by two months, so version numbers don't give the order. State the scope in your changelog: these dates are for the Claude API, Claude Platform on AWS, Claude Models on Google Cloud (Anthropic managed) and Microsoft Foundry. Amazon Bedrock and Claude Models on Google Cloud (Google managed) set their own schedules.